**Briefing: the Code w/ Claude 2026 session on Claude Managed Agents**

The program of Code w/ Claude 2026 included a session titled "How to get to production faster with Claude Managed Agents." Its subject was Managed Agents, an offering on the Claude Platform for developers who build agents.

*What was billed.* Anthropic's description of the session promised two things. The first was coverage of the fundamentals of building and deploying a production-grade agent. The second was a customer account: attendees would hear firsthand how Rakuten is using Managed Agents to power its work.

*The problem it started from.* The description opened by looking back at how agents had been built. In Anthropic's telling, building agents used to mean spending development cycles on four kinds of work:

1. secure infrastructure
2. state management
3. permissioning
4. reworking agent loops for every model upgrade

The fourth item is tied to a repeating event, since the rework was described as coming with every model upgrade.

*Anthropic's claim.* The description grouped these four tasks into a single layer and stated that Managed Agents now handles it. The wording addressed to developers was: "Managed Agents, on the Claude Platform, now handles that layer for you." This statement is Anthropic's own characterization of the product, made in presenting the session, while the account of Rakuten's use was billed as the firsthand part.